**Computing Claude Code managed settings with a program**

An administrator who wants a program to work out the organization's managed settings when Claude Code starts configures `policyHelper`. To say which executable should run, the administrator sets `policyHelper.path`. Repeating the run in the background at an interval is the job of `policyHelper.refreshIntervalMs`, and the length of time Claude Code waits on the helper comes from `policyHelper.timeoutMs`. All four keys belong only in the managed settings the organization deploys, not in `~/.claude/settings.json` or a project's `.claude` settings files.